**Does the 20-block lookback limit go away if the system places the breakpoint?**

*A colleague claims Claude's automatic caching is smarter and searches the entire history for a match.*

Your colleague is mistaken. Automatic caching (a top-level `cache_control` field) runs on the same underlying caching infrastructure as explicit breakpoints (`cache_control` on content blocks). The lookback window is unchanged: when searching backward for a previously written cache entry, the system checks at most 20 positions per breakpoint, counting the breakpoint itself as the first.

The other rules carry over too. Minimum token thresholds are the same, context ordering requirements are the same (the prefix runs `tools`, `system`, then `messages`), and so is pricing. What the automatic mode takes over is choosing the breakpoint's position and moving it forward.